Microsoft Foundry stands apart from the other four cloud platforms that the Anthropic Python SDK integrates with, because its support ships inside the base package. The plain install command is enough:

```bash
pip install anthropic
```

Amazon Bedrock, Claude Platform on AWS and both forms of Claude Models on Google Cloud are installed differently, through extras (optional add-ons named in brackets, such as `"anthropic[bedrock]"`).